**I'm defining a type for the Claude Tag detach response. Does it include the Bundle's ID or a timestamp?**

Neither appears. When you detach a Bundle through the Claude Tag API (beta, Claude Enterprise organizations only), the confirmation has three fields:

```json
{
  "type": "bundle_target_deleted",
  "bundle_target_id": "btgt_011CZkZpBv9yQd6wKhAr8MnU1CZkZwPd5fSj8tMxUr3ZcH",
  "id": "btgt_011CZkZpBv9yQd6wKhAr8MnU1CZkZwPd5fSj8tMxUr3ZcH"
}
```

The `type` field is `bundle_target_deleted`. Both `bundle_target_id` and `id` carry the same `btgt_` value, which identifies the Bundle target, meaning the single attachment to a Slack channel or workspace that was removed. If your code needs the Bundle's `capp_` ID afterward, keep it from the request, because you had to send it there to detach.